A malformed ID and an unknown ID fail in different ways when a Claude Enterprise organization signs someone out. With no `user_` prefix, the path value draws a 400; when the ID matches nobody in the organization, the result is 404. Three more conditions share the 400 status: targeting the primary owner (`cannot_sign_out_primary_owner`), calling from an organization without access to the endpoint (`organization_not_enrolled_in_beta`), and leaving out the `anthropic-beta` value, which the message then states. These are responses of the Admin API's beta `POST /v1/organizations/users/{user_id}/sign_out`.